Someone who holds a brokerage account at Questrade and wants to look over their portfolio, pull real-time market data, or explore trades from within Claude can find a plugin for that purpose in the Claude marketplace. The plugin connects Claude to the user's brokerage account and carries the brokerage's own name, Questrade.